**Updating the tool is step zero**

Correct project and workspace values achieve nothing if the command-line tool is too old to read them. On Claude Models on Google Cloud (Anthropic managed), a CLI build below 1.39.0 disregards the platform's settings, and its traffic may end up at the Claude API. A developer should upgrade first and configure second. The target is the newest `ant`, with 1.43.0 as the lowest version to accept, and `ant apply` has a version requirement of its own.